Where do the keys actually live? A biotech lab's engineer, told to find every credential left in Kubernetes by the breached link between Claude and the lab's sample inventory, needs a map.

In a Helm install of the MCP tunnel stack for Claude Enterprise, the credentials sit in these Kubernetes Secrets:

| Secret | Contents |
| --- | --- |
| `mcp-tunnel` | The certificate authority (CA) and server certificate that setup stored |
| `tunnel-connect` | The connect token |
| `tunnel-setup` | The setup token |
| `tunnel-ca` | Your own CA |
| `tunnel-tls` | Your own server certificate |

The lab's cluster may not match the table, because a Secret's name changes when a connect token or your own CA is replaced. List the real names before deleting anything:

```bash
kubectl -n mcp-tunnel get secrets
```

Look for `mcp-tunnel` and for each Secret created for a token, a CA or a certificate.